To name a transport or proxy type in code built on the Anthropic Python SDK v1, import it from `httpx2`, the package that handles HTTP in v1. The types are `httpx2.BaseTransport`, `httpx2.AsyncBaseTransport` and `httpx2.Proxy`, and a proxy can also be given as a URL string. The SDK offers no top-level shortcut for them anymore: v1 dropped the two unused `httpx` aliases that 0.x exported, `anthropic.Transport` and `anthropic.ProxiesTypes`.